# Help desk exchange: a chemist's first week with Claude Science in Claude

**Chemist:** I added my projects from the standalone Claude Science app to Claude. How do I sketch a molecule now?

**Support:** On a computer, ask Claude for a molecule file and open it. Select **Edit** to draw. When you finish, select **Done** and then **Save**, which has Claude save your edit.

**Chemist:** In the app I typed `/btw` during long runs. Can I still do that?

**Support:** Side chats, including `/btw`, aren't available yet in Claude Science in Claude.

**Chemist:** My old side chats are missing from the project as well.

**Support:** They don't come over, and they stay where they were. The same applies to bookmarks, unsent comments, earlier versions of edited messages, helper agents' replies and other tools' results. If you still have access to the app, copy any side chat, bookmark or comment text that you want to keep.

**Chemist:** I can't find the earlier drafts of a figure either.

**Support:** Older versions of files stay behind too, along with files you hid and files that look like credentials.

**Chemist:** And the code Claude ran for me? I don't see it in the moved chat.

**Support:** Look in the project's files. Most code Claude ran comes over as separate files, together with what it printed, and it doesn't appear in chats. In organizations with HIPAA compliance enabled, the printed output doesn't come over unless something else that comes over repeats it.